Two properties can be predicted through the plugin in Claude: lipophilicity, expressed as LogD, and acid/base ionization, expressed as pKa. Anyone who needs the full suite of absorption, distribution, metabolism, excretion, and toxicity (ADMET) models has to contact the company through https://www.inductive.bio/book-a-demo. The MCP server that offers the LogD and pKa models is Inductive Bio's, listed in the Claude marketplace.